An operations coordinator deleted a conversation in which she had used an app supplied by one of her connectors, and she asks whether the data that app saved went with it. These are MCP Apps, and in Claude Desktop on third-party (3P) the data they save can be in `IndexedDB/` and `Local Storage/` in the application-data directory. What deletion removes depends on the version and on how the data is used. In Claude Desktop 20.10192.0 or later, when the app deletes a conversation, it also deletes whatever an MCP App saved for that conversation alone. Data that the MCP App shares between conversations can stay, so she shouldn't assume that deleting one conversation cleared everything the app stored.